# Decision Guide: Is the DCF Result Consistent with the Market?

When a discounted cash flow (DCF) model is finished, the DCF command in the financial-analysis plugin of Anthropic's anthropics/financial-services repository tells Claude to validate it with four cross-checks. Three of them compare the model with a peer group of comparable public companies.

**What EV/EBITDA does the DCF imply, and how does it compare with the peer median?** EV/EBITDA is enterprise value divided by earnings before interest, taxes, depreciation and amortization. If the implied figure sits far from the peers, Claude is told to investigate why. The command's own illustration is a DCF implying 25x when peers trade at 12x.

**What P/E does the DCF imply?** The implied price-to-earnings ratio is set against the peer median P/E.

**How much of enterprise value comes from terminal value?** Terminal value is the part of the valuation attributed to the period beyond the explicit projections. The command says it should make up 50-70% of EV.

**What growth is embedded in the valuation?** The implied growth is compared with peer growth rates.

These checks draw on peer data gathered earlier in the workflow, where the command lists four comps outputs to capture. Knowing what each one is for shows where to look when a check fails:

- Median EV/EBITDA informs the terminal value exit multiple.
- Median EV/Revenue is a sanity check on the DCF output.
- Peer growth rates are the benchmark for revenue projections.
- Peer margins are the benchmark for margin assumptions.